**Where project configuration comes from in a GitHub Actions run**

Files such as `CLAUDE.md`, `.mcp.json` and the `.claude/` folder are picked up by Claude from the directory in which the workflow step executes, and the action's setup steps are executed from that location too. In effect, the step is the same as launching Claude Code in that directory. This is how the Claude Code Base Action, `anthropics/claude-code-base-action`, treats its working directory, and its README makes the caller responsible for trusting it.